Months ago, an organization administrator named Tomás wrote shell scripts that manage his company's MCP tunnels by calling `/v1/organizations/tunnels`. A colleague's newer script uses paths beginning with `/v1/tunnels`, and Tomás wonders which of the two is current.

The colleague's paths are the newer ones. The Claude API's Tunnels API, whose endpoints sit under `/v1/tunnels`, supersedes the Admin API endpoints at `/v1/organizations/tunnels`. The older Admin API endpoints remain available during a migration window, so Tomás's scripts have time to be moved over.

When he migrates, each Tunnels API request needs the header `anthropic-beta: mcp-tunnels-2026-06-22`. Archiving a certificate, for example, is `POST /v1/tunnels/{tunnel_id}/certificates/{certificate_id}/archive`. He should also know that the Tunnels API is in research preview and may change without a deprecation period.